A solo developer is wiring notifications into a recipe-planning app that uses Claude Managed Agents. Her habit with new services is to click through setup quickly and come back for the keys later, once the server code is ready.

That habit does not work for Managed Agents webhooks, the signed POSTs Anthropic sends when a resource changes state. Creating an endpoint in the Console under Manage -> Webhooks produces a signing secret, which the handler needs to verify deliveries. The secret has the prefix `whsec_`, is 32 bytes, and is shown only once, at creation.

She should copy and store it before leaving that screen. Her server then receives it through the `ANTHROPIC_WEBHOOK_SIGNING_KEY` environment variable, which is where the SDK's `client.beta.webhooks.unwrap()` method reads it. The same Console page also supports secret rotation.